**Q: Haven't paid a cent for the Claude API this month, since everything ran on our Team plan's pooled credits. Is our spend toward the monthly cap still zero?**

It isn't. Claude API usage paid for with the credits included in a Claude Max, Ultra, or Team plan counts toward your Claude Console organization's monthly spend cap, the ceiling on what the organization can spend in a calendar month. If your team has used $150 USD of plan credits this month, that $150 USD counts against the cap.

More generally, these credits don't change how rate limits and spend limits work. They are a way of paying for usage, and both kinds of limit continue to apply to that usage.